**Q: I've built up memory notes in Claude Desktop already. I assume importing my claude.ai memory overwrites them?**

It doesn't. When you import claude.ai memory into Claude Desktop on third-party (3P), the setup where the app talks to your organization's own inference provider, the notes that you already have are not replaced. Memory comes over when you select **Bring Claude’s memory too** in the import wizard's **Review** step, a checkbox offered in version 20.10192.0 or later if the export contains memory.

One condition stops memory from arriving at all: if your administrator has turned memory off, the import brings none of it.